# How to Prepare a Request for the deck-refresh Skill

The deck-refresh skill in the pitch-agent plugin of Anthropic's anthropics/financial-services repository swaps figures across an existing presentation without rebuilding it. These steps help an analyst answer the questions that the skill tells Claude to raise.

**1. Check that the job fits.** The skill covers quarterly refreshes, earnings updates, comp rolls and rebased market data. Wording such as "roll this forward", "refresh the comps", "swap in the new earnings" or "update the deck with Q4 numbers" describes the kind of request that it serves.

**2. Choose how to deliver the numbers.** In Phase 1 Claude is to ask, through `ask_user_question`, which of three routes you are using.

- A pasted old-to-new mapping leaves the least room for doubt.
- With an uploaded Excel file, expect to confirm which column is which before the data is trusted.
- If you give only the new values, Claude works out what each replaces and must confirm that with you first. The skill calls a "$512M" assigned to revenue when you meant gross profit "a quiet disaster".

**3. Decide about derived numbers.** When revenue moves, growth rates and share percentages computed from it may go stale. You will be asked whether to recalculate them or leave them, and they stay as they are unless you request the recalculation.

**4. Say whether speaker notes matter.** The search covers text boxes, table cells, chart data labels, axis labels, the chart source data that drives the bars, footnotes, source lines and small print. Speaker notes are included if you care about them.